**Side by side: the chunk request and the merge request in Claude's legal meta-summarizer**

Anthropic's meta-summarization example for the Claude API sends two kinds of request. Chunk requests summarize slices of an agreement, and one merge request combines those partial summaries. Both are driven by a function called `summarize_long_document()` in Python; the TypeScript, Go and Java versions name it `summarizeLongDocument()`, PHP uses `$summarizeLongDocument()`, and C# uses `SummarizeLongDocument()`.

| | Chunk request | Merge request |
| --- | --- | --- |
| Material | Agreement text | Chunk summaries in `<chunked_summaries>` tags |
| System role | Real estate legal analyst | Legal expert summarizing notes on one document |
| Output | Bullets under XML headers | The same |

In this Python merge step, `client` is `anthropic.Anthropic()`, `chunk_summaries` is the list of partial summaries, `details_to_extract` lists the aspects to cover, and `model` defaults to Claude Opus 5.6 (`claude-opus-5-6`).

```python
details_to_extract_str = "\n".join(details_to_extract)

final_summary_prompt = f"""
You are looking at the chunked summaries of multiple documents that are all related.
Combine the following summaries of the document from different truthful sources into a coherent overall summary:

<chunked_summaries>
{"".join(chunk_summaries)}
</chunked_summaries>

Focus on these key aspects:
{details_to_extract_str}

Provide the summary in bullet points nested within the XML header for each section. For example:

<parties involved>
- Sublessor: [Name]
// Add more details as needed
</parties involved>

If any information is not explicitly stated in the document, note it as "Not specified". Do not preamble.
"""

response = client.messages.create(
    model=model,
    max_tokens=max_tokens,
    system="You are a legal expert that summarizes notes on one document.",
    messages=[{"role": "user", "content": final_summary_prompt}],
)
return next(block.text for block in response.content if block.type == "text")
```

The two joins differ: summaries are concatenated with an empty string, while the details are separated by newlines. The closing instructions repeat those of the single-document prompt, asking for bullets inside an XML header per topic, "Not specified" for anything not explicitly stated, and no preamble. The function's result is the first text block in the response.